Finding unassigned work, issues in the current sprint, or anything created in a relative date range takes one short expression each in Canopy, a JIRA-like project management app:

```
assignee = EMPTY
sprint = ACTIVE
created >= -7d
```

Plain field matches use `=`, as in `type = Bug`, `priority = High`, `epic = "CAN-10"` or `labels = "frontend"`. Full-text search is written `text ~ "search term"`, an absolute date as `due < 2024-01-15`, and a numeric comparison as `storyPoints > 5`. This is the JQL-like filter syntax defined in `prompts/canopy/BUILD_PLAN.md` in Anthropic's archived anthropics/riv2025-long-horizon-coding-agent-demo repository.